**Q: I see two flags under the resources capability in MCP, and both sound like "notify me about changes." What's the actual difference?**

They cover different kinds of change. In the Model Context Protocol (MCP) 2026-07-28 specification, the `resources` capability has two optional features.

`listChanged` concerns the collection. It states whether the server will emit notifications when the list of available resources changes.

`subscribe` concerns individual resources. It states whether the server supports resource-specific update notifications for resources that a client requested through `subscriptions/listen` using the `resourceSubscriptions` filter.

A client that wants to keep its catalog of resources current should look at `listChanged`. A client that wants updates about one particular resource, such as `file:///project/src/main.rs`, should check `subscribe` and request that resource through `subscriptions/listen`.